**Is there a way for Claude to run a long series of tool calls without stopping to respond after each one?**

Programmatic tool calling on the Claude API does this. The model writes a single script, and that script makes all the tool calls from a code execution container. Between those calls the model isn't sampled, and it reads only what the script prints. For example, to add up a year of insurance payouts from a tool that returns one page at a time, the script fetches the pages and the model reads just the total. Expect a fixed overhead for starting the container and writing the script, so skip it for jobs with only a few calls and small results.